Where should an agent act alone, and where should it return to a human? Anthropic put that question to Asana's Chief Product Officer, Arnab Bose, who drew the line between execution and decisions. Judgment calls go to a person, with the necessary context attached, while the agent independently does work such as request triage, brief drafting and the flagging of compliance gaps. How much freedom it gets is something a team can tune to the stakes. This is how Asana AI Teammates are meant to operate.